**I keep hitting Escape in VS Code and stopping Claude by accident. Can I disable that? And what else came with that update?**

Turn off `claudeCode.escapeStopsClaude`, a setting added to the Claude Code VS Code extension in 2.1.330. With it off, Escape does not stop Claude.

Two more settings arrived in the same release. `claudeCode.pinPrompt` lets your message scroll away instead of staying pinned, and `claudeCode.contextUsageThreshold` controls when the context indicator shows.

The extension also gained new commands in 2.1.330. `/fork` forks a conversation after its last reply, and `/workflows` opens the agent map with running workflows.